**Why the `ncr-writeup` skill automates recurrence and escape**

Anthropic's Claude for Manufacturing plugin, published in the anthropics/claude-plugins-official GitHub repository, contains a skill called `ncr-writeup` for writing nonconformance reports (NCRs). One of its reference files covers two steps, the recurrence search and the escape notification, and gives a single reason for both. Everyone agrees that these steps should happen, yet they are skipped, because they fall due at the moment when everybody is busy. The skill therefore has Claude trigger each step without being asked.

*Recurrence.* The skill tells Claude to search for earlier occurrences automatically when the NCR is written, not when somebody thinks to request it. The argument concerns attention: detection is the only moment at which anyone is looking at this part and this defect, so a question left unanswered then is never answered.

*Escape.* The skill defines an escape as a nonconforming part that reached a customer. The condition is met as soon as containment places any suspect quantity at `at_customer` or `installed_at_customer`. Claude is then to produce a customer notification draft as the very next output, so that nobody has to remember it under time pressure. The skill calls this "the single most valuable piece of automation in the skill" and says that it is valuable precisely because it is boring.

*Where automation stops.* Claude drafts the notification but does not send it. Nothing customer-facing leaves without a quality owner's approval, which is the plugin's Chain 2 and Chain 5 approval gate. In the skill's words, "Speed is the point; unattended sending is not."